**Spend limits during a Postgres outage on a Claude apps gateway**

When a Claude apps gateway cannot reach its Postgres store, the default is to keep inference running, with spend enforcement failing open. The alternative keeps developers who are over their cap blocked, at the cost of blocking all other developers too while the store is unreachable. Failing closed needs an `admin:` block in `gateway.yaml`, and it is chosen by changing `fail_closed_on_error` in the `enforcement` block from `false` to `true`.

```yaml
enforcement:
  fail_closed_on_error: false   # default: fail open
```